**Seeing `kind=unrelated` / `pattern=foreign_prefix` on a thinking block with Claude Sonnet 5.5. Which history edit causes that?**

None. That result means the block came from another conversation. Sonnet 5.5 has preserved thinking: the block's `signature` records the conversation that produced it, and the Claude API requires a match when the block is replayed. A prefix edit is a change to content already sent in the same conversation, such as truncating old turns. Here your app has put one conversation's thinking into a different conversation's request, which is a session-keying bug. Look at how you key stored transcripts, find out why two conversations got mixed, and fix the key.